Someone on a Claude Team plan might begin a task in the browser and later continue it on a phone or in the desktop app. The same person may also want Claude to reach folders and applications on their computer, which becomes possible after linking that computer through Claude Desktop; linking is a choice and not a requirement. Both behaviors belong to the unified Claude experience, the merged chat and Cowork mode labeled Chat and Cowork unified in Organization settings.